# Claude Cowork: Working by Delegation

Claude Cowork is a mode of Claude inside the Claude desktop app in which Claude works on tasks alongside the user. Anthropic's introductory video describes it as "Claude Code for the rest of your work." Cowork is best understood as a different way of working with Claude, and thinking of it as a smarter chatbot misses what it is for.

The idea at its center is delegation. A user describes the outcome they want and hands Claude the entire piece of work, including gathering the context, doing the analysis, using the tools and producing the files. Claude plans the work, executes it and returns it completed. The unit of exchange is a finished job, where an ordinary conversation deals in single replies.

This explains the kind of task Cowork is designed for. It suits multi-step, longer-running work, meaning tasks that cross several tools, take a while to complete and end in a real artifact. Cowork handles that whole arc from start to finish.

Chat, the conversational mode of Claude in the same desktop app, keeps its role. Cowork does not replace it. A person still goes to Chat to think through a problem, draft and refine text, brainstorm, ask questions or use Claude as a sounding board. Someone deciding how to frame a proposal might talk it over in Chat, and then turn to Cowork when the job becomes collecting the material and assembling the document.